Fixes for vulnerabilities found by a Claude Security plugin scan reach your code only when you apply them. The procedure is to read the note that comes with a patch, go to the repository root in your shell, use `git apply`, and give that patch a separate pull request. The patches sit, already reviewed, in the `patches/` folder of the report. You get them by running `/claude-security` again in Claude Code, selecting **Suggest patches**, and marking the findings you want fixed.